**Can a single key both list our Claude Enterprise groups and fetch each group's members through the Compliance API, or do I need two keys?**

One Compliance Access Key does the whole job if you create it with two scopes. `read:compliance_org_data` covers List Compliance Groups and Get Compliance Group, the calls that return the group records themselves. List Compliance Group Members, which returns the people inside one group, requires `read:compliance_user_data`. A key holding only the first scope is enough for group records but not for membership, so select both when you create it. The key type matters as well: only Compliance Access Keys (`sk-ant-api01-...`) are accepted, and a call authenticated with an Admin API key (`sk-ant-admin01-...`) returns 403 Forbidden.